**I administer our Adobe Experience Manager instance. Could an author use the Claude plugin to get around the access rights that I've set for them?**

Not according to the plugin's listing in the Claude marketplace, which states: "All changes respect your AEM permissions." AEM is Adobe Experience Manager, and the permissions meant are those of the person using the plugin. The statement applies to all changes made through the plugin, whose listed abilities include creating, editing and publishing pages and content fragments and generating renditions of assets. This is the listing's own claim about the plugin, made in that one sentence.